**Which OpenSSH build qualifies for SSH remote sessions on Windows**

A Windows device that uses OpenSSH for Claude Desktop's remote sessions needs a client that qualifies and that security software permits to run. If an administrator has set `sshClientPath`, the check applies to the program at that path, and a non-Microsoft client is possible there as long as `sshTransport` is `system-openssh` and the setting isn't delivered by the Enterprise Admin Console. With no path configured, the requirement is version 9.4 or newer of Microsoft OpenSSH, also called Win32-OpenSSH.